At least 24 hours is the notice a clinic client is asked to give, by phone, when rescheduling: "If you need to reschedule, call us at [clinic phone] at least 24 hours before." The same letter states the date, the time, the address or room (or a number for a phone meeting), the student's name, and which documents to bring. This is the appointment confirmation template of `client-letter`, a skill in the legal-clinic plugin of Anthropic's anthropics/claude-for-legal repository.